After merging two grocery brands under one holding company, a developer points her plugin rollout job at both brands' Claude Enterprise organizations using a single key. It changes settings for one brand and never touches the other.

This is how Enterprise Admin API keys are bounded. A Claude Enterprise organization normally belongs to a parent organization, which can hold several linked organizations, and the two brands are linked in this way. Sharing a parent does not widen a key, though. Most scopes (the permissions on a key) act only on the organization the key is created in, and `write:plugins` is not among the exceptions.

Only three kinds of scope can reach further: Compliance API scopes, the group scopes `read:rbac_groups` and `write:rbac_groups`, and the audit scope `read:org_audit`. For the rollout job, she needs a key created in each brand's organization.